**Q: I'm new to Claude's memory stores and keep seeing "memory version" mentioned. What is that, and when does one get made?**

Think of it as a single line in a memory's change history. In the Claude API's beta memory store endpoints, a memory version is represented by the `BetaManagedAgentsMemoryVersion` object, and it captures two things: one change to a memory, and who made that change.

A new one appears each time the memory changes, one version per change. If a memory is changed three times, its history gains three versions. You can look up any of them individually with `GET /v1/memory_stores/{memory_store_id}/memory_versions/{memory_version_id}`, passing the store's `memstore_...` ID and the version's `memver_...` ID.